A teammate told Kwame about a review of code changes that Claude Code runs in the cloud. Kwame, a backend developer who has never signed in to claude.ai on his laptop, wants to try it on a payments refactor and wonders whether his setup qualifies.

The feature is the `ultra` option of the `/code-review` command, which is the cloud review. It requires a claude.ai account. Claude Code 2.1.172, released June 10, 2026, changed `/code-review` to keep `ultra` visible for people who are not signed in to claude.ai, together with an explanation that the cloud review needs such an account.

Seeing `ultra` in the list therefore doesn't mean Kwame can use it yet. He runs `/code-review`, reads the explanation beside `ultra`, and needs to sign in with a claude.ai account before the cloud review is open to him.